A game studio's platform team lists the domains that Claude Code's sandbox may reach in its server-managed settings. The build team keeps its own domains in a file on each workstation. Tomás wants both lists honored once the managed lock is on.

Claude Code's sandbox locks work across admin sources, which are remote settings, MDM or OS-level policies, and managed settings files. A `true` in any one of them turns a lock on, even if that source isn't the selected one:

```json
{
  "sandbox": {
    "network": { "allowManagedDomainsOnly": true },
    "filesystem": { "allowManagedReadPathsOnly": true }
  }
}
```

While the network lock is on, Claude Code unions `sandbox.network.allowedDomains`, together with `WebFetch(domain:...)` allow rules, across every admin source. While the filesystem lock is on, it unions `sandbox.filesystem.allowRead` the same way. Both teams' entries therefore count. The user-writable HKCU registry is not an admin source.